The person who lays out a brokerage's printed reports asks how many graphics the first report on a new stock will include, and whether they will be sharp enough for print. Task 4 (Chart Generation) of the initiating-coverage skill, part of Anthropic's financial-services repository, produces 25-35 professional financial charts as PNG or JPG files at 300 DPI, which the skill treats as print quality. Claude works from the detailed instructions in `references/task4-chart-generation.md`, which also hold the specific list of required charts. The minimum is 25, and the skill explicitly says not to stop at 10-15. Low-quality or placeholder images are not allowed, and each visualization is meant to be a unique, well-formatted chart.